**Q: I'm nudging things around in a pitch deck's XML and have no feel for where a logo, title or footer normally sits. Are there ballpark coordinates I can start from?**

The PowerPoint XML reference in the pitch-deck skill (Pitch Agent plugin, anthropics/financial-services repository) lists typical positions for four elements. The values are in EMUs, PowerPoint's XML unit of 914400 per inch:

| Element | X | Y |
|---|---|---|
| Logo (top-right) | 10800000 | 200000 |
| Title | 342583 | 286603 |
| Subtitle | 402591 | 1767390 |
| Footer | 342583 | 6435334 |

The title and footer share the same X value, 342583, while the subtitle starts slightly further right at 402591. For scale, the reference gives the common 16:9 slide as 12192000 EMUs wide and 6858000 EMUs high. A position is written in the `<a:off>` element, as in its logo example:

```xml
<a:off x="10800000" y="200000"/>
```